# Test plan: validating a `browser_state` block in Python

An executor for the Claude API's browser use tool (`browser_toolset_20260801`) describes open tabs in a `browser_state` content block inside its `tool_result`. The Python checker below encodes the block's structural rules so that unit tests catch violations early.

```python
import unicodedata

def text_ok(value):
    return len(value) <= 4096 and not any(
        unicodedata.category(c) == "Cc" or c in "\u2028\u2029" for c in value
    )

def check_result(result, member):
    blocks = [b for b in result["content"] if b["type"] == "browser_state"]
    assert len(blocks) <= 1
    if result.get("is_error"):
        assert not blocks
    for block in blocks:
        tabs = block["tabs"]
        assert len(tabs) <= 100
        active = [t["tab_id"] for t in tabs if t.get("active")]
        assert len(active) == (1 if tabs else 0)
        for t in tabs:
            assert t["tab_id"]
            assert all(text_ok(t[k]) for k in ("tab_id", "title", "url"))
        changes = block.get("state_changes")
        assert changes is None or 1 <= len(changes) <= 200
        opened = [c["tab_id"] for c in changes or [] if c["type"] == "tab_opened"]
        assert set(opened) <= {t["tab_id"] for t in tabs}
        if member == "new_tab":
            assert len(opened) == 1 and opened == active
```

**Rules the checker covers**
- A result has at most one block, and an error result has none.
- `tabs` may be empty; otherwise exactly one entry is active.
- `state_changes` lists side effects (download events and `tab_opened` entries). The API rejects an empty array, so the field is omitted when nothing happened.
- Each `tab_opened` identifier also appears in `tabs`.
- A `new_tab` block has a single `tab_opened` entry matching the active tab.

**Rules that need scenario tests**
- `tabs` is the complete inventory after the call, so unchanged tabs must still be listed.
- A tab that the call opened and that closed before completion gets no `tab_opened` entry.
- `new_tab` reports the opening URL, such as `about:blank`, and not a later redirect target.
- Only results for browser member calls carry the block, and omitting it signals that no tab state is being reported.

Passing `text_ok` shows that the length and character limits are met. Those limits are no defense against prompt injection.